Elena, a freelance web designer, has Claude Code working on a client's site when one of Claude's actions is blocked. She turns back to the screen and finds a short notice that she has never seen before:

```
Sandbox prompt closed
```

She assumes something is broken and starts thinking about which settings to dig through. The recovery is a single request: when Claude Code shows `Sandbox prompt closed`, ask Claude to try the blocked action again. Elena types, "Try the action that was blocked again." The step is identical whether she uses the Claude Code CLI, the Desktop app or a cloud session, since all three wrap the same CLI.